**A colleague told me "Claude Security" is simply the name of the Claude Code plugin. So installing the plugin means our repos are being monitored, correct?**

No, two different things share that name. The managed Claude Security product is a hosted scanning service that monitors the repositories connected to it, and it is available on the Enterprise plan. The Claude Security plugin for Claude Code is a separate tool whose scans run in your session, from your shell, or in a GitHub Actions job that you add. If you want a managed service watching your repositories, or want scans on Claude Mythos, the product at https://claude.com/product/claude-security is the one to look at.